A growth manager at a subscription business keeps rerunning the same database queries to see who is adopting a new feature, and each time he starts from scratch with no record of what he noticed before. Jess Yan, Claude Managed Agents product manager, built an adoption analytics agent on Managed Agents for this kind of work, described in "Product development in the agentic era." It has persistent access to her organization's internal databases and skills for understanding its data schemas, and it runs queries to surface interesting outliers and patterns. Because it has memory of prior runs, she says, it can build on prior findings and continuously advance its perspective. The pieces to copy are database access, schema skills and memory.